**Starring and listing sessions in Zoom Team Chat**

Starring or unstarring a channel or a contact user takes one call in Zoom's API: PATCH `/chat/users/{userId}/events`, with the operation ID `starUnstarChannelContact`. Listing a user's chat sessions takes another: GET `/chat/users/{userId}/sessions`, with the operation ID `getChatSessions`. No other operations belong to the Chat Sessions tag of the Zoom Team Chat API, according to the endpoint inventory (`team-chat.md`) of the Zoom plugin in the anthropics/knowledge-work-plugins repository.